**A key the agent can use but never read**

Printing the environment during a debugging run, a release-notes agent exposed a real Notion key in its output. The developer wants the sandbox's command-line tools to authenticate without the agent ever seeing the value.

Claude Managed Agents (beta, header `managed-agents-2026-04-01`) offers the `environment_variable` credential, kept in a vault (a per-user credential collection). `secret_name` is the variable's name. The sandbox holds only an opaque placeholder, and the real secret replaces it at egress, as an outbound request leaves. In Python, with an existing `vault`:

```python
env_credential = client.beta.vaults.credentials.create(
    vault_id=vault.id,
    display_name="Notion API key for sandbox",
    auth={
        "type": "environment_variable",
        "secret_name": "NOTION_API_KEY",
        "secret_value": "ntn_your-secret-here",
        "networking": {
            "type": "limited",
            "allowed_hosts": ["api.notion.com"],
        },
    },
)
```

This suits CLIs, SDKs and direct API calls whose client sends the secret verbatim in the request. The host must also be allowed at the environment level, and self-hosted sandboxes aren't yet supported.